**We're about to adopt async tools in Claude Managed Agents. Does anything change in how we detect calls that need approval?**

One assumption stops holding. Ordinarily, a call under the `always_ask` policy makes the session emit `session.status_idle` and pause until you send a `user.tool_confirmation` event. With async tools, only the call that asks for confirmation waits, and `session.status_idle` might not come at all. A client that treats that event as its sole trigger can miss a pending confirmation.

Look at the tool-use events themselves. An `agent.tool_use`, `agent.mcp_tool_use` or `agent.custom_tool_use` event whose `evaluated_permission` is `"ask"` is the kind that accepts a confirmation, which you send with that event's `sevt_...` ID in `tool_use_id`.